**`held` in the `reloadPlugins()` response (TypeScript Agent SDK)**

`held` reports what happened when `reloadPlugins()` was called with `{ holdOnCacheImpact: true }`, the TypeScript Agent SDK option (v0.3.268 or later) that holds a reload which would invalidate the prompt cache.

- `true`: the reload wasn't applied, and collection fields such as `commands` and `plugins` describe the session as it still is. Call `reloadPlugins()` again without the option to apply it anyway.
- `false`: the check found no cache impact, and the reload was applied.
- Absent: the option wasn't passed, or the Claude Code executable is older than v2.1.268 and applied the reload.